**Q: I'm fairly new to this. The rejoin flow in our Zoom Contact Center app keeps failing, and I don't know where the problem might be. Any ideas?**

Start from the three likely causes given in "Common Drift and Breaks", the troubleshooting guide in the Contact Center skill of the partner-built Zoom plugin for Claude. A mismatch in the deep link's scheme or host is one. Another is that the rejoin URL or the web relay page has not been configured. The last is that the app's lifecycle hooks or context have not been initialized. You can find the plugin and this guide in the GitHub repository anthropics/knowledge-work-plugins.